# Worked Example: Taking Zoom Scope Names Apart

The Zoom Meeting tables in the granular OAuth scopes reference of the Zoom plugin (a partner-built Claude plugin in Anthropic's knowledge-work-plugins repository) build scope names from a prefix, an action and a resource, joined by colons. The action is `read`, `write`, `update` or `delete`, and `:admin` or `:master` can be appended. Creating a meeting, for instance, lists `meeting:write:meeting`, `meeting:write:meeting:admin` and `meeting:write:meeting:master`.

**Example 1: `meeting:write:batch_registrants:master`.** The prefix is `meeting`, the action `write`, the resource `batch_registrants` and the suffix `:master`. It belongs to batch registration. Its neighbors are `meeting:write:registrant` (add), `meeting:read:registrant` (get), `meeting:delete:registrant` (delete), `meeting:read:list_registrants` (list) and `meeting:update:registrant_status` (update status). All six registrant scopes are listed unsuffixed, with `:admin` and with `:master`.

**Example 2: `device:delete:zpa_device:admin`.** Here the prefix is `device` and the resource is `zpa_device`, where ZPA stands for Zoom Phone Appliance. The scope is for deleting a ZPA device by vendor and MAC address. With `write` as the action, `device:write:zpa_device` assigns a device to a user or common area. The rest of the family is `device:write:zpa_os_app` (upgrade firmware or app), `device:read:list_zpa_versions` (version info) and `device:read:user_setting` (settings by user ID). ZPA scopes are listed only with `:admin` or `:master`.

**Example 3: `device:update:zdm_device_assignment:admin`.** This scope is for changing a device association, and it is the only one listed for that endpoint. Related endpoints have two forms each: `device:read:list_groups:admin` or `device:read:list_groups:master` for ZDM group info, and `device:write:group:admin` or `device:write:group:master` for assigning a device to a group.